# Where dynamic workflows run, and what "beta" means for them

In Claude Managed Agents, a workflow is a program that an agent writes to run many other agents and combine their results. One execution of such a program is a workflow run. Dynamic workflows is the name of the feature that lets an agent write these programs and start runs of them.

The feature is in beta, and that status holds on every model. No choice of model gives a developer a version of dynamic workflows that has left beta.

Developers reach the feature through the Managed Agents API, which offers it on three platforms:

| Platform | Status of dynamic workflows | Model coverage listed |
| --- | --- | --- |
| Claude API | Beta | All models |
| Claude Platform on AWS | Beta | All models |
| Claude Models on Google Cloud (Anthropic managed) | Beta | All models |

The rows are identical, so status and listed model coverage give no reason to prefer one of the three platforms over another.

Beta status has a practical consequence for requests. Claude Platform uses beta headers to open up experimental features and new model capabilities ahead of their arrival in the standard API. Dynamic workflows sit behind one such header, `managed-agents-2026-04-01`, and an application needs it in order to use workflows and workflow runs. The header is named for Managed Agents as a whole, and it is the only beta header listed as required for dynamic workflows.